A Go program that calls Claude's beta Files or Skills services and gets responses shaped like the GA ones is seeing the result of Anthropic Go SDK release 1.68.0, dated 2026-08-27. That release dropped the dated beta header pins, `files-api-2025-04-14` for Files and `skills-2025-10-02` for Skills. As a result, `client.Beta.Files` matched the shapes of `client.Files`, and `client.Beta.Skills` matched those of `client.Skills`, under `Beta`-prefixed type names. Anyone who includes either header in a raw HTTP request continues to get the older beta shapes.